**Session will not start: HTTP 400 in a `limited` cloud environment**

A 400 error at session creation in Claude Managed Agents (beta header `managed-agents-2026-04-01`) can come from two lists that disagree. Say an enabled `web_search` tool permits `arxiv.org`, but the cloud environment runs with `limited` networking and does not cover that host. The request is refused, and so is any session update that introduces an uncovered entry. Either drop `arxiv.org` from the tool's `allowed_domains`, or add it to the environment's `allowed_hosts`. The check applies to `web_fetch` too.